Building custom apps from within Claude is among the uses listed for a marketplace plugin that works through Omni's semantic model. Five of its tools have names that concern apps or drafts. Four contain "App" (`getApp`, `getAppDraft`, `patchApp` and `putApp`), and the fifth is `publishDraft`. The plugin that provides them is Omni Analytics, found in the Claude marketplace.